**Q: Surely ownership structure and the debt maturity schedule are required charts in the initiating-coverage skill?**

Neither is required. Both appear among the ten optional charts in Step 4B of Task 4 of the initiating-coverage skill, in Anthropic's financial-services repository. Claude may add 1-10 of these on top of the 25 required charts:

- chart_19: Customer Acquisition Trends
- chart_20: Unit Economics Evolution
- chart_21: Product Roadmap Timeline
- chart_22: Geographic Expansion Map
- chart_23: R&D Investment Trends
- chart_24: Sales & Marketing Efficiency
- chart_25: Working Capital Trends
- chart_26: Debt Maturity Schedule
- chart_27: Ownership Structure
- chart_35: Analyst Price Target Distribution

The optional numbers are therefore chart_19 through chart_27, plus chart_35.